**Missing or expired claude.ai sign-in when running `/web-setup`**

Connecting GitHub to cloud sessions from the Claude Code CLI needs a valid claude.ai sign-in, and a sign-in that worked before may have expired. To restore it, run this at the Claude Code prompt and use your claude.ai account:

```text
/login
```

After that, run `/web-setup` a second time. You can recognize the problem by the response that `/web-setup` gives: "Not signed in to Claude. Run /login first."